**Spelling and order of `repositories` and `read_only_repositories`**

`repositories` (write access) and `read_only_repositories` (read-only access) follow the same spelling and ordering rules in the response of Get Bundle Repositories, the beta Claude API endpoint that lists a Claude Tag Bundle's GitHub repositories. Each entry is spelled as GitHub spells it now. Each list is sorted by code point after lowercasing.